**Q: What can Windsor.ai's Claude plugin actually change in Google Ads?**

According to its Claude marketplace listing, the Windsor.ai plugin can create Search and Display campaigns, ad groups and responsive search ads in Google Ads, and it can pause or enable them. On the spending side, it sets budgets, bidding strategies and target CPA or ROAS (cost per acquisition or return on ad spend). It also sets geo and language targeting, ad schedules, keywords, negative keywords and Customer Match lists. The listing adds that Claude asks for confirmation before each change runs and that new campaigns and ads are created paused.